The sandbox runtime (`@anthropic-ai/sandbox-runtime`, a beta research preview) denies network access by default, so allow the domains a Claude Code session needs. Allow `api.anthropic.com`, or the endpoint of your configured provider. Allow `claude.ai` and `platform.claude.com` too, because OAuth sign-in and token refresh require them. If you use a third-party provider, leave `api.anthropic.com` on the list alongside its endpoint: the WebFetch domain safety check calls that domain by default unless you set `skipWebFetchPreflight: true`.